**Why a file path doesn't show who owns a line**

Knowing where a file sits in the Anthropic SDK for TypeScript is not enough to say whether a line came from the generator or from a person. Hand-written imports, methods and entire blocks appear inside many generated files, and no comment marks those files as generated. Most of the repository is produced from the OpenAPI spec. Its CLAUDE.md places this guidance among language-independent rules, whose wording it says is identical in this API's SDKs for other languages, under the heading "Rules every generated repository shares."